**"Chats" or "sessions": reading a refused project delete**

Whether a refused project delete mentions chats or sessions reveals which kind of project the Claude Compliance API was asked to remove. The wording "was not deleted as it has sessions attached to it that this API cannot delete" belongs to the new projects experience. The wording "cannot be deleted as it has chats attached to it. Delete or detach all chats, and try deleting the project again" belongs to classic projects, those with `is_coordinated` equal to `false`. Each is a 409 Conflict from `DELETE /v1/compliance/apps/projects/{project_id}`.